**Q: I saw something called "What If the Theorist Built This" while browsing Claude plugins. The name tells me nothing. Who made it and what's it for?**

It is a plugin listed in the Claude plugin marketplace on claude.com, and its author is Lex from SigmaStudioz. The listing sums up its purpose in one sentence: "Find the rule behind a family of results, predict the next case before building, and pick where the rule says success is possible." Put plainly, the idea has three steps. You take a group of related results and work out the rule that explains them. You use that rule to predict how a new case will turn out before anything gets built. Then you choose to work where the rule indicates success can happen.

**Q: Lex's "What If the Theorist Built This" plugin bundles several skills, right? One for prediction, one for testing?**

No. The plugin, by Lex from SigmaStudioz, includes a single skill, named `what-if-the-theorist-built-this`, and that one skill covers both jobs. According to its description in the Claude plugin marketplace, it directs Claude to find the one rule behind a family of related results, predict the new case from that rule before anything is built, and aim the cheapest test at the rule itself. The same skill also covers giving a plain-verdict review when asked for one. Rule-finding, prediction, testing and review are all parts of that one skill.